A support agent for an online bike shop started with read-only tools for looking up orders. The developer is about to add functions that issue refunds and email customers, and expects some built-in pause before they run.

The agent uses the tool runner (beta) in the Claude API SDKs, the helper that drives the tool-use loop. The runner executes the application's tool functions automatically whenever Claude requests them. A refund function registered with it runs as soon as Claude calls it, unless the developer adds a gate.

For tools with side effects, such as sending emails, modifying databases or making financial transactions, two safeguards are needed. Validate the inputs, for instance by checking a refund amount against the order. Gate destructive operations behind human approval. The manual agentic loop is the recommended place for approval, with the check made inline before the function is called.